The Claude API's List Federation Rule Workspaces endpoint, `GET /v1/organizations/federation_rules/{federation_rule_id}/workspaces`, lists the workspaces where a federation rule is enabled, and it has a strict authentication requirement. The request must carry an OAuth access token with the `org:admin` scope. Admin API keys are not accepted on this beta endpoint, so a script that authenticates with such a key has to switch to an `org:admin` OAuth token before calling it.